# Worked example: a long reply through the Telegram plugin for Claude Code

The Telegram plugin for Claude Code reads its settings from `~/.claude/channels/telegram/access.json`. That file's top-level keys are `dmPolicy`, `allowFrom`, `groups`, `mentionPatterns`, `ackReaction`, `replyToMode`, `textChunkLimit` and `chunkMode`. This example follows the last four, which shape delivery, using these values:

```json
{
  "ackReaction": "👀",
  "replyToMode": "first",
  "textChunkLimit": 4096,
  "chunkMode": "newline"
}
```

An approved user sends the bot a question whose answer runs to about 9,000 characters.

**On receipt.** The bot reacts to the inbound message with 👀, the emoji set in `ackReaction`. That emoji works because it belongs to Telegram's fixed whitelist of reactions, and the key has to hold an emoji from that list. Had the value been an empty string, no acknowledgement reaction would appear.

**Deciding to split.** Telegram rejects any message over 4096 characters, so the answer cannot go out whole. `textChunkLimit` is the threshold at which a reply is divided into chunks, and here it is 4096.

**Choosing the cut points.** `chunkMode` selects the strategy. The value `newline` prefers paragraph boundaries when breaking the text. The alternative, `length`, would cut at the limit itself.

**Threading the chunks.** `replyToMode` determines how the chunks attach to the user's message, and it accepts `first`, `all` or `off`. With `first`, which is also the default, only the opening chunk is threaded under the question. Under `all` every chunk would be threaded, and under `off` each would be sent standalone.

Any of the four keys can be changed from the session, for example with `/telegram:access set ackReaction ""` to turn the reaction off.